All of your IAM roles but one must be allowed to use the replacement key when you change the encryption key of an Amazon S3 customer-owned storage bucket for Enterprise Frontier Safeguards (beta) on Claude Platform. This applies to roles built with your own tooling. The work extends to write conditions that mention the key by name, which you find on the `transcripts` role and the `review` role. The single role you skip is `media-erasure`.